**Q: Installed Claude for Manufacturing, but Autodesk Fusion won't connect. What am I missing?**

Fusion's address is already set in the plugin's `.mcp.json`, but it needs one action from you before it will connect. In the Fusion desktop app, go to Preferences → General → API and enable Fusion MCP Server. That server runs locally on your machine, and it needs Fusion open with a document, so check that a document is actually open.

The port is the other thing to look at. If you changed it from 27182, you must set `FUSION_MCP_PORT` for Claude for Manufacturing to connect.